# Troubleshooting: an OAuth-protected MCP server exits at launch or returns 500

These entries apply to the Model Context Protocol (MCP) authorization example servers for protocol version 2026-07-28.

**The process quits as soon as it starts.** The TypeScript and Python examples download the authorization server's metadata during startup, so an unreachable authorization server ends the process. The TypeScript version has two explicit checks:

```typescript
const metadataResponse = await fetch(METADATA_URL);
if (!metadataResponse.ok) {
  throw new Error(`Metadata request failed: ${metadataResponse.status}`);
}
const oauthMetadata = (await metadataResponse.json()) as OAuthMetadata;
if (oauthMetadata.issuer !== ISSUER) {
  throw new Error(`Unexpected issuer: ${oauthMetadata.issuer}`);
}
```

**"Metadata request failed".** Confirm that `METADATA_URL` is the address of the authorization server's metadata, taking care when the issuer has a path. With the issuer `https://auth.example.com/tenant1`, RFC 8414 puts the path at the end: `https://auth.example.com/.well-known/oauth-authorization-server/tenant1`. OpenID Connect usually puts it first: `https://auth.example.com/tenant1/.well-known/openid-configuration`.

**"Unexpected issuer".** `ISSUER` differs from the `issuer` field of the fetched document. Replace it with that field's exact value. Anyone adapting the C# example will find the same two settings under the names `issuer` and `metadataUrl`.

**Requests get 500 instead of 401 (TypeScript SDK).** The `requireBearerAuth` middleware from `@modelcontextprotocol/express` picks the status from what your token verifier throws. This exception produces a 401:

```typescript
throw new OAuthError(OAuthErrorCode.InvalidToken, "Invalid access token");
```

Every other exception produces a 500. The example deliberately rethrows errors from the `jose` library with the codes `ERR_JWKS_TIMEOUT`, `ERR_JWKS_INVALID` and `ERR_JOSE_GENERIC`. Those codes mean the signing keys could not be fetched, not that the token is bad. The example logs such errors after the text "Could not verify the token:", so look there first.